**Q: So what was next on Spotify's list for its Claude coding agent?**

In Anthropic's case study on Spotify's use of the Claude Agent SDK, Spotify's team said the opportunity ahead was less about raw tooling and more about capability building, meaning helping engineers learn to craft prompts that make AI a force multiplier in their workflow. Two technical steps were also described as still ahead. Deeper integration of Claude Code into Spotify's Continuous Integration infrastructure was expected to improve both success rates and code quality. Spotify also planned to extend the background coding agent to macOS and iOS codebases, aiming to accelerate client engineering velocity.